**`limit` on the compliance activity list**

The `limit` query parameter caps how many results one call to `GET /v1/compliance/activities` in the Claude Compliance API returns. It is optional and defaults to 100. Accepted values run from a minimum of 1 to a maximum of 5000. Because `limit` is an upper bound, a page may contain fewer activities while `has_more` is still `true`.

```
GET /v1/compliance/activities?limit=500
```